**`gh` on my laptop reads the repo fine. Claude Code's PR ultrareview says my connected GitHub account can't see it. Fix?**

Since your local `gh` CLI login can read the repository, run `/web-setup` in Claude Code to connect that login to your Claude account. A pull request ultrareview clones in the cloud with the connected account, which is the one named in `Your connected GitHub account can't see <owner>/<repo>`.

The alternative is installing the Claude GitHub app at https://github.com/apps/claude/installations/new. When `/web-setup` isn't available in a session, the message names only this app install. After either change, rerun `/code-review ultra <PR#>` or `claude ultrareview <PR#>`.